**Worked example: a credit deal in Hebbia's Matrix**

Matrix is the product that Hebbia, an AI platform for institutional finance, built to make qualitative analysis of unstructured, proprietary documents systematic. Such documents usually hold the information that gives a finance customer an edge, and they have been harder to analyze at scale than structured quantitative data. A credit deal shows how the work proceeds.

**The material.** The deal comes with a credit agreement, amendments and side letters, each running hundreds of dense technical pages. The target is the full covenant package, meaning financial terms and operating restrictions alike. Covenants are the protections a lender writes in for itself.

**The request.** The user asks in plain language, and Hebbia's meta-prompting turns the request into prompts. Claude then runs each step of the analysis across the documents, and each answer appears in a separate cell of the Matrix grid, which makes the work transparent, traceable and steerable.

**Extraction.** Earlier Claude Sonnet and Opus models already let Matrix extract and synthesize the covenants.

**The analysis on top.** As of July 2026, Hebbia was reaching for the rest of the job with Claude Fable 5: checking the covenants against live monitoring data, flagging risks, and drafting a first version of the covenant review and an internal memo. Credit firms used to pay outside teams a great deal to write that review by hand.

**Related test evidence.** On open-ended analysis in Hebbia's testing, Claude Fable 5 reasoned from a wider cross-section of the data and reached conclusions the team thought worth a closer look. Researcher Joe Renner traced this to how the model holds a long task together. It keeps every part of a request in view, prompts its own sub-agents and tools so the right facts come back, and grounds each claim in its source document rather than inferring it.